A contractor named Tomás is writing a Terraform output that summarizes a client's research agent. For one agent, the list of per-tool memory settings comes back with nothing in it, and for another it isn't alphabetical. He wonders whether something is broken.

Both results fit how the `anthropic_beta_bedrock_agent` data source works. This data source belongs to the Anthropic Terraform provider (`anthropics/anthropic`, public beta) and reads a Managed Agents agent on Amazon Bedrock. Its read-only attribute `tools.memory_toolset_20261030.configs` holds the entries that the request sent, kept in the request's own order. If the request sent no entries, the list is empty.

So the empty list tells Tomás only that no entries were sent, and the order in the other list reflects how the request arranged them. The resolved default configuration is reported separately, in `tools.memory_toolset_20261030.default_config`.